**`usage.total_tokens` and its neighbors in an embeddings reply**

`usage.total_tokens` reports token usage in the JSON that the Atlas Embedding and Reranking API returns for a Voyage AI embeddings request. It sits beside three other top-level fields, as this shortened reply for two inputs shows:

```json
{
  "object": "list",
  "data": [
    {"object": "embedding", "embedding": [-0.013131560757756233, 0.019828535616397858 /* ... */], "index": 0},
    {"object": "embedding", "embedding": [-0.0069352793507277966, 0.020878976210951805 /* ... */], "index": 1}
  ],
  "model": "voyage-4",
  "usage": {"total_tokens": 10}
}
```

The top-level `object` is `"list"`, `model` names the model, and `data` holds the vectors. Every `data` item has `"object": "embedding"`, a float array called `embedding` and an `index`.